Hannah spent an afternoon searching the MCP schema for a message type or field that carries a token for cross-call state, because she wants her document-editing server to follow the official format. She found nothing.

There is nothing to find. In SEP-2567, the Model Context Protocol proposal created on 2026-03-11, explicit state handles are a tool-design pattern and not a new protocol construct. They have no schema and no wire format. The protocol change itself is the removal of sessions, and handles are what remains for expressing state across calls. Hannah designs them into her own tools, the way the proposal's example has `create_basket()` return a `basket_id` that `add_item(basket_id, ...)` later accepts. One of her tools returns an ID, and her other tools take that ID as input.